`ANTHROPIC_WORKSPACE_ID` is required in a Claude Workload Identity Federation exchange only if the federation rule is enabled for all workspaces or for more than one. The `ant` CLI differs from the SDK here: it passes the variable into the exchange only through a federation profile, and its `--workspace-id` flag never reaches the exchange. For such a rule, give the CLI a federation profile that sets `workspace_id`, and set `ANTHROPIC_PROFILE` to that profile's name.